**Bare tool name deny rules in Claude Code**

A deny rule made of a bare tool name, such as `Bash` or `WebFetch`, stops Claude from calling that tool from the next request on. The rule can be added by editing a settings file or through `/permissions`, including in the middle of a turn. Its effect on the prompt cache depends on tool search. With tool search active, the default on supported models, tool definitions stay the same and the cached prefix survives. With tool search unavailable or disabled, Claude Code removes the definition, which invalidates the cache, and removing the rule later invalidates it too.